**Q: Team plan here. How do I keep people without a Claude account from using Claude in Slack, and is it airtight?**

On the Team plan, the Claude Tag access toggle is labeled **Restrict to your organization**. An Owner turns it on at **Claude's access > Channels > Slack**, on the **Advanced** tab under **Access**. Once it's on, only Slack users with a Claude account in your organization can use Claude.

There is one gap to plan for: the Team toggle doesn't always require sign-in in Slack Connect channels. Outside those channels, each person needs a connected Claude account in your organization. If your goal is to require sign-in from everyone who sends Claude a request, also turn Claude off in Slack Connect channels.